Hours of manual comparison are saved, according to Anthropic lawyer Mark Pike, when Claude checks contract versions against each other. Someone reviewing a contract in Google Docs can type "Hey Claude, do you think this language would meet our needs?" and receive an answer there, along with suggested edits posted as comments in real time. Across tools like Google Docs and Office 365, Claude highlights changes and recommends commercial playbook language. Anthropic presented this in December 2025 as its legal team's contract redlining tool.